Having moved a car-wash membership app's Ruby code to the regular path for Claude's instruction folders, the developer wonders why the client still has a preview path, and whether a future opt-in feature would require setting headers manually.

The folders are Agent Skills, and the beta namespace still has a job. Starting with Ruby SDK 1.67.0, `client.beta.skills` no longer sends `skills-2025-10-02` and returns the same shapes as `client.skills`, and it takes beta names through `betas` for Skills features that are in beta. To opt in to one, the app calls `client.beta.skills` and passes that feature's beta name in `betas`.

Spelling varies by language: `Betas` in C# and Go, `.addBeta()` in Java, and `.add_beta()` in Rust. On Ruby releases before 1.67.0, the namespace adds `skills-2025-10-02` automatically and is typed to the beta shapes.